Three months after launching a podcast show-notes generator, its developer notices two symptoms. The account holds thousands of identical saved assistant configurations that nothing uses, and each job spends time on an extra API call before work begins.

Both come from one line. The handler calls `agents.create()` from Claude Managed Agents (beta) on every invocation. An agent is a persisted configuration meant to be reused, so creating one per episode accumulates orphaned agents and pays the create latency for nothing.

The remedy is to take `agents.create()` (`POST /v1/agents`) out of the hot path. The developer runs it once in a setup script and stores the returned ID, for instance in an env var. The per-episode handler then loads the ID and calls only `sessions.create()` (`POST /v1/sessions`), which starts a session, one run of that agent, with a reference such as `agent: "agent_abc123"`.